# Design note: treat Claude's link confirmation as a normal path in your MCP App

An MCP App, an app that a connector embeds in Claude, asks to open outside pages with the `ui/open-link` request. For a web URL, Claude's default is to show the **Open external link** modal with the destination URL first, which keeps embedded apps from redirecting users silently. A connector in the Connectors Directory can allowlist destinations to skip the modal, but the design shouldn't depend on that.

**The modal can appear despite an allowlist.** It shows for web destinations that aren't listed or that were added after the last published directory update. Requests sent without user activation, meaning no real gesture such as a click came first, don't bypass it. The app may also run outside the directory, as a custom or local connector during development or in a self-hosted deployment, where no allowlist can be declared. The app has to remain usable in all of these situations.

**Make the URL recognizable.** The user decides by reading the destination in the modal, so the surrounding interface should give enough context for that URL to make sense. A button labeled "View pricing on example.com" prepares the user for `https://example.com/pricing`.

**Handle both answers.** Confirming opens the link in a new tab. Dismissing, on the web and in Claude Desktop, returns a result with `isError: true`.

**Don't over-read success.** When the modal is bypassed, the request resolves successfully once Claude attempts the open. That response says nothing about whether the browser opened the tab, so it isn't evidence that the user arrived at the destination.